**Q: Pretty sure every Claude model defaults to the same effort level. Right?**

Wrong, the default depends on the model. Effort is the parameter that steers how much a model thinks under adaptive thinking, and on the Claude API its defaults are:

| Model | Default effort |
| :---- | :---- |
| Claude Sonnet 4.6 (legacy) | `high` |
| Claude Fable 5.2 | `high` |
| Claude Opus 5.6 | `medium` |
| Claude Sonnet 5.6 | `medium` |
| Claude Haiku 5.5 | `medium` |

Among the current lineup, only Claude Fable 5.2 shares the `high` default of Claude Sonnet 4.6. When you compare Claude Sonnet 4.6 with Claude Opus 5.6, Claude Sonnet 5.6 or Claude Haiku 5.5 on the Claude API without setting effort, you are comparing `high` against `medium`.